A startup founder, impatient with being asked to confirm things, wants to know what the pauses in his video job actually save him. The QuickDesign skill (anthropics/claude-plugins-community) answers with a cost-asymmetry summary of three actions.

Emitting the plan summary, its Gate 1, costs 0; catching a wrong duration or resolution there, before any generation, saves 100%. A banana edit, the Nano Banana reference image, costs 12-48 credits; catching wrong framing or composition at that point saves 50× downstream. A Seedance R2V run, the reference-to-video render, costs 400-600 credits; if it comes out wrong the credits are already burnt and it must be re-run, which adds up to 2x the cost of the original. The skill describes both gates as cheap insurance against expensive mistakes.